Claude Sonnet 5 was introduced on June 30, 2026 as the next generation of the Sonnet model family, under the Claude API ID `claude-sonnet-5`. It supported a context window of 1M tokens and a maximum output of 128k tokens. Pricing started at an introductory $2 / $10 USD per MTok (million tokens), and that rate was made the standard price on August 10, 2026.